Not every denial under `auto` in the Claude Managed Agents beta means that the call was dangerous. A refusal issued without a determination, for example at a spend limit or with credits exhausted, is marked `indeterminate`, while one judged dangerous is marked `high_risk`. The `indeterminate` value also appears with `ask`, where an undecided call is paused for your approval. These values arrive in `reason_code`, which is meant for client logic and audit records and not as end-user text.

```json
{"type": "auto", "evaluated_permission": {"type": "deny", "reason_code": "indeterminate"}}
```